# Tool activity in a reconstructed transcript: calls versus results

The Compliance API builds a local session transcript (a Claude Enterprise feature covering sessions on users' machines, such as Claude Code) from the Claude API calls captured while the session ran. Tool use is treated asymmetrically in that reconstruction: calls are included, while results contribute only their text portions. Included content is returned as sent, except for size truncation, and credentials, URLs, and personal data are left unredacted.

Every entry in the response's `data` array has type `compliance_local_session_message` and the fields `id`, `role`, `model`, `created_at`, `provenance`, and `content`. The call sits in the `content` of an assistant message:

```json
{
  "type": "tool_use",
  "id": "toolu_01AbCdEfGhIjKlMnOpQrSt",
  "name": "Read",
  "input": "{\"file_path\":\"tests/auth_test.py\"}",
  "truncated": false
}
```

Note that `input` is a string of encoded JSON, so reading `file_path` takes a second decode. The result sits in a user message and names the call through `tool_use_id`:

```json
{
  "type": "tool_result",
  "tool_use_id": "toolu_01AbCdEfGhIjKlMnOpQrSt",
  "name": "Read",
  "is_error": false,
  "content": [{ "type": "text", "text": "def test_login_expiry():\n    ..." }],
  "truncated": false
}
```

A file read like this one yields text, so both halves are visible. Web search and code execution differ. The query or the code remains readable in `input`, but non-text items in the result collapse into one `[N non-text item(s) not shown]` entry, and the result block's `truncated` becomes `true`. An answer citing those search results keeps its text, loses its citation metadata, and is flagged `truncated: true` too.

Connectors add a case in which even the call is thin. When connector text is kept in a file, `input` contains only a reference to that file, and a saved result offers the path plus a short preview.